**Another team owns our Idira Secrets Manager tenant. What should my request to them list so my service can federate to the Claude API?**

Ask for three things on the Secure Workload Access (SWA) side. First, a trust domain with a node group that assigns your service a SPIFFE ID. Second, the SWA Agent running on the host where the service runs. Third, the trust domain's `jwt.token_ttl` set to `3600` seconds or less. That setting concerns the lifetime of the JWT-SVID, the short-lived token that carries the SPIFFE ID and that Workload Identity Federation exchanges for an Anthropic access token. By default, Anthropic rejects JWT-SVIDs that last longer than `3600` seconds, so a higher value breaks the exchange.